**PreModelSwitch timeouts and other exit codes in Claude Code**

A PreModelSwitch hook, which Claude Code v2.1.251 or later runs before a requested model switch, has a default timeout of 30 seconds. If the hook has not responded when its timeout expires, the switch is blocked. Exit codes behave differently: a code other than 0 or 2, with no valid JSON output, counts as a non-blocking error, and the switch goes ahead. The exception is a hook whose failure blocks the action, in which case the switch does not proceed.